Sixteen weeks into a plan, a marathon-coaching app is resending a great deal of Claude's old reasoning with each check-in. The developer wants lighter requests but assumes that any deletion spoils the rest.

Preserved thinking, the Claude API check that verifies replayed `thinking` blocks against the conversation that produced them, permits three ways of trimming, all documented under "Leave out thinking":

1. Remove blocks from the start of the history, oldest first.
2. Remove blocks from the end.
3. Remove all of them.

The blocks that remain must be an unbroken run of the original sequence. Of ten blocks, keeping 7 through 10 is valid, and so is keeping 1 through 4. The price is the discarded reasoning, and the kept blocks stay valid. Removing a block from the middle invalidates all later ones, and restoring a removed block invalidates those produced in its absence.